A systems architect at a media company has to draw one diagram for a review: how spoken words in a Zoom call end up as saved text. She also needs the audio format, because the next component has to accept it.

The "Transcription Bot (Linux)" guide in the partner-built Zoom plugin for Claude lays out the architecture in four stages. A meeting starts. A Meeting SDK bot running on Linux/Docker comes next. It produces a raw audio stream in PCM format at 32kHz, 16-bit. That stream goes to a transcription service, which the guide's diagram labels AssemblyAI.

Three numbered steps accompany the flow. First, the bot gets an OBF token, used to join external meetings, via the REST API. Second, it calls `StartRawRecording`, which enables raw data access. Third, the transcript is stored.